To decide which Claude projects to archive, an IT script at a catering company looks for low message totals. It flagged the menu-planning project, whose chats often move into Cowork cloud sessions, sandboxes where Claude runs code. The chefs say they use it daily.

An undercount in the Claude Enterprise Analytics API fits the symptom. Get Chat Project Usage left out some messages in project chats, such as those sent after a chat moves into a Cowork cloud session. A fix announced November 23, 2026 for November 24, 2026 was to count most of them, both there and in List User Activity filtered by `project_id`. In Get Chat Project Usage, `message_count`, `distinct_conversation_count`, and `distinct_user_count` could rise, and more projects could appear.

The script should pull data again for November 20, 2026 (UTC) and later. Earlier days were not recounted.